**Q: Won't a pile of skills eat my context in Claude Code? I've been rationing them.**

There's little reason to ration. Until a skill is needed, the only part of it that loads into context is its description, the text in `SKILL.md` that triggers the skill. The procedure stays out until the skill comes into play. So packaging every procedure you repeat, whether a release checklist, a migration recipe or a pre-PR check, costs little. The cost is small but not zero, since the descriptions themselves do load.